**`MessageCreateParamsContainerUnion.OfString` after a programmatic tool call (Go)**

`OfString` is the member of `anthropic.MessageCreateParamsContainerUnion` that passes a container id back to the Claude API. With programmatic tool calling in the Anthropic Go SDK, where a tool sets `AllowedCallers` beside the code execution tool, the request that follows a pending call must carry the container id this way. The API rejects the request when the id is missing.

```go
id := response.Container.ID
// in the next anthropic.MessageNewParams:
Container: anthropic.MessageCreateParamsContainerUnion{OfString: anthropic.String(id)},
```